The browser use tool is an Anthropic-defined client toolset on Claude Platform. Anthropic specifies the tools, while your application supplies the browser and runs every call against its own browser automation; nothing executes on Anthropic's side. Claude reads and acts on live webpages through it, which has two consequences to weigh before you deploy. Everything a page supplies is untrusted input, and the actions Claude takes can have real effects.